The Message Batches API supports up to 300k output tokens when the `output-300k-2026-03-24` beta header is used with one of nine models: Claude Opus 5.5, Claude Opus 5, Claude Opus 4.8, Claude Opus 4.7, Claude Opus 4.6, Claude Sonnet 5.5, Claude Sonnet 5, Claude Sonnet 4.6 and Claude Haiku 5.5. Claude Mythos 5.2 does not appear in that group; its listed maximum output is 128K tokens, the synchronous Messages API limit.